**I listed two models in `inferenceModels`. Which one do new chats open on?**

The first one. In Claude Desktop on third-party (3P), `inferenceModels` lists the models that the picker offers, and its first entry is the default model. New chats, tasks, and Code sessions start on the default model until a user picks another model. With this Amazon Bedrock list, the default is `us.anthropic.claude-sonnet-5`:

```json
{
  "inferenceModels": [
    "us.anthropic.claude-sonnet-5",
    "us.anthropic.claude-opus-5"
  ]
}
```

To make `us.anthropic.claude-opus-5` the default, move it to the top. Whether a user's own choice carries over to later conversations and sessions is something that you can control separately.